`user-added` and `user-removed` are the Zoom Video SDK events for participants joining and leaving a session. The `build-zoom-video-sdk-app` skill in the partner-built Zoom plugin (anthropics/knowledge-work-plugins) counts both among the required events for a web app. On `user-added` the app checks `bVideoOn`. On `user-removed` it detaches the departing participant's video by passing `payload.userId` to `stream.detachVideo()`, where `stream` is the session's media stream.

```javascript
// When participants join/leave
client.on('user-added', (payload) => { /* check bVideoOn */ });
client.on('user-removed', (payload) => { stream.detachVideo(payload.userId); });
```